A customer-managed encryption key (CMEK) used with Claude is in one of four states. *Not attached* is the starting state. *In use* means Claude reads and writes your data. *Unavailable* means requests fail. *Deleted* means Anthropic can't recover your data. Attaching takes the key from not attached to in use, one way only. Disabling the key or removing Anthropic's access makes it unavailable within 1 hour, and re-enabling it or restoring access returns it to in use. Deleting the key leads to deleted from either in use or unavailable.